**Q: There were only three of us when the Claude Team plan came out in 2024. I remember thinking we could just buy three seats at $30 each. Was that possible?**

No. You have the price right, since the Claude Team plan that Anthropic announced on May 1, 2024 cost $30 per user per month. However, it came with a minimum of 5 seats, so a three-seat purchase fell below the threshold. At the announced price, the smallest permitted subscription of 5 seats works out to $150 per month. These figures describe the terms at the May 1, 2024 announcement.